`"enabled"` (Go `environments.MemorySyncDeletionsEnabled`) is the default for `memory_sync_deletions`, the `EnvironmentWorker` option named `memorySyncDeletions` in TypeScript and `MemorySyncDeletions` in Go. In self-hosted Claude Managed Agents sandboxes (beta), it lets a local file deletion carry over to the memory store, but only after a later sync confirms that the file is still missing. The value `"disabled"` (Go `environments.MemorySyncDeletionsDisabled`) never deletes from the store. Uploads and downloads proceed the same way under every value.